**How to give Claude a new tool or MCP toolset partway through a conversation**

Suppose an assistant on the Claude API starts with a small `tools` array, and twenty turns later the user asks for something that needs another tool. A beta added on September 22, 2026 lets you define that tool without editing `tools` and without invalidating the prompt cache.

1. Send the `inline-tools-2026-09-15` beta header.
2. Add a mid-conversation system message, meaning a system message placed among the turns, that holds a `tool_addition` block.
3. Put the complete definition in the block's `tool` field:

```
tool: {"type": "tool_definition", "definition": {...}}
```

The same mechanism lets you change a tool's schema or move a server tool to a newer version. Adding and removing tools by reference falls under this header as well.

**When the addition is an MCP toolset.** Send the MCP connector's `mcp-client-2026-09-15` beta header alongside `inline-tools-2026-09-15`. With both headers present, the definition can be an MCP toolset. The response then records the tool list fetched from each server in an `mcp_tool_listing` block. Return that block in later requests and the list is pinned.

**Do not force the new tool on models that reject forcing.** After adding a tool, it is tempting to set `tool_choice` to type `tool` or `any`. Claude Opus 5.5 (`claude-opus-5-5`) launched on September 22, 2026 returning a 400 error for both types, as Claude Fable 5.1 does. On those models, set `tool_choice` to `auto` and use strict tool use.